A revenue operations analyst is writing an internal guide for colleagues who look for similar companies and their decision-makers in Claude. She needs the exact tool names for starting a search, previewing it and confirming a paid preview.

The Enrichley plugin for Claude lists parallel tools for Company Lookalike, which finds and scores similar companies, and People Search, which finds decision-makers:

```
# create discovery
enrichley_create_company_lookalike_discovery
enrichley_create_people_search_discovery

# preview
enrichley_preview_company_lookalike
enrichley_preview_people_search

# confirm paid preview
enrichley_confirm_paid_company_lookalike_preview
enrichley_confirm_paid_people_search_preview
```

Her guide can note that each feature has one create-discovery tool, one preview tool and one paid-preview confirmation tool. Enrichley says previews within the free allowance are free. Colleagues work in plain language inside Claude.